An object with the `id` `tnl_01Hx9Kp2RtQvMn3sWbYdLcF8`, the `type` `"tunnel"` and the `domain` `a1b2c3d4.tunnel.anthropic.com` is a sample MCP tunnel record. The same object has the `display_name` `"Production"`, the `workspace_id` `wrkspc_01AbCdEfGhJkLmNpQrStUvWx` and a `created_at` timestamp of `2024-10-30T23:58:27.427722Z`. These values make up the example 200 response of the Admin API's Get Tunnel endpoint (`GET /v1/organizations/tunnels/{tunnel_id}`), which Anthropic has deprecated and which keeps working only through a migration window.